A program manager has a year of overlapping initiatives and no clear order for them. Maggie Flinn, Lead Program Manager at HubSpot, handled an enablement roadmap by giving Claude Cowork raw materials and a clear ask. She described the parameters (quarterly goals, monthly milestones, and a focus on user engagement across HubSpot's AI tools) and added context on team structure, adoption data, and governance needs. Cowork returned a six-pillar roadmap with phased goals across the full year, specific deliverables on timelines, and a progression from foundation to scale to optimization. Flinn said this structural thinking saves her the most time, because sequencing parallel workstreams into a coherent plan would normally take her hours.